A staff accountant at a furniture distributor has two dozen unexplained items left over from recent bank reconciliations and no way to tell which ones are harmless and which have been sitting too long. The reconciliation skill in the finance plugin of Anthropic's knowledge-work-plugins GitHub repository addresses this by sorting reconciling items, the differences found between two sets of balances, by age so that stale ones needing escalation stand out. It uses four buckets. Items 0-30 days old are "Current", items 31-60 days old are "Aging", items 61-90 days old are "Overdue", and anything 90+ days old is "Stale". Each status carries its own action, from simple monitoring up to management escalation. The skill does not provide financial advice, and qualified financial professionals should review reconciliations before sign-off.